GCC High and DoD tenants of Microsoft Entra need three adjustments for Claude Desktop gateway single sign-on, where users reach an LLM gateway with their work accounts. The application is registered at `https://entra.microsoft.us`. Every setup value that would contain `login.microsoftonline.com` uses `login.microsoftonline.us` instead. Sign-in for these tenants goes through the system browser and not through the OS identity broker.